**Git credential helper and sign-ins for `/ship` and `/steward`**

Your git credential helper holds the sign-in that git keeps for a repository, and Claude Code's `/ship` and `/steward` commands can send that sign-in to the web API of GitLab, Bitbucket, or Azure DevOps. If the helper is `store`, the credential sits on disk unencrypted. A token that you paste into a sign-in dialog goes somewhere else: it's kept in the macOS Keychain or with your Claude login.